**Retention and audit trails for Agent Skills: two separate questions**

Agent Skills are organized folders of instructions, scripts and resources that Claude uses through the code execution tool. How long their data is kept and whether changes to them are logged are governed by different mechanisms.

*Retention.* Zero Data Retention (ZDR) arrangements do not cover Agent Skills. Anthropic's standard data retention policy applies both to Skill definitions and to execution data.

*Audit through the Compliance API.* An organization that has its Compliance API on gets an Activity Feed, which records when Skills and Skill versions are created or deleted. The feed covers changes that come from three places: the Claude Console, a CLI sign-in and a Developer API key. Recording happens only while the Compliance API is on. Anything done while it is off goes unrecorded and cannot be recovered later, so setup must come before any reliance on the trail.

*Audit through a cloud provider.* On two platforms, Skills API requests are audited with the provider's own logs, which must be turned on:

| Platform | Log to turn on | Caveat |
| --- | --- | --- |
| Claude Platform on AWS | AWS CloudTrail data events | |
| Claude Models on Google Cloud (Anthropic managed) | Data Access logs in Cloud Audit Logs | Can miss actions in the Claude Console |

On Google Cloud, the gap for Console actions is closed by turning on the Compliance API and reading its Activity Feed alongside the Data Access logs.